**Q: Does the iubenda plugin for Claude just make cookie banners? That's the impression I got.**

No, the banner is only one of its outputs. With "iubenda: Privacy policy & cookie banner", a plugin in the Claude marketplace, you can generate three documents: a privacy policy, a cookie policy, and terms and conditions. They can be for a website or for an app.

The banner follows those documents in iubenda's description of the workflow. You generate the policies and terms, then set up a cookie banner that collects cookie consent from your visitors. All of these steps are done by asking Claude.